When a Claude Code deep link (a `claude-cli://` URL) lands you in your home directory even though it names a repository such as `acme/web-gateway`, Claude Code hasn't yet recorded where that clone lives. There are two fixes. You can start `claude` from within the local clone a single time, after which its location is known, or you can rewrite the link to give an absolute directory through `cwd`. The limitation comes from the `repo` parameter, which matches only clones Claude Code has previously seen.